**Q: I ran `/clear release-prep` expecting my fresh Claude Code session to be called release-prep, but it has no name. Bug?**

That's the intended behavior. `/clear` starts a new session with an empty context and saves the previous one. A name passed to it labels the session you're leaving:

```text
/clear release-prep
```

Here the old session becomes `release-prep` and the new session starts unnamed. You can name the new one with `/rename`.

Running `/clear` with no argument works differently. The new session keeps a name that you set yourself with `--name` or `/rename`. It doesn't keep an AI-generated session title, which is the short summary Claude Code generates for a session you haven't named.